A QA engineer, Dmitri, has filled in half of a long form that an MCP server sent mid-call when he hits `Esc` by reflex. He expects to have lost his typing, and he still has to test how the server copes with a refusal.

His input is safe in the MCP Inspector TUI, the Inspector's terminal interface. In a sampling dialog (the server asks for a model response through `sampling/createMessage`) or a form elicitation dialog (the server asks the user to fill in fields), `Esc` only opens a one-line prompt. From that prompt, `r` rejects a sampling request, while `d` declines and `c` cancels an elicitation. Any other key returns to the form with everything he typed intact.

To test the refusal paths of a form elicitation, Dmitri presses `Esc` then `d` on one run and `Esc` then `c` on the next.